A coworking space app's developer knows that her Claude organization keeps its data outside the US, so she coded for `503` when adding to Claude's Slack setup. She receives `400` `cmek_not_ruled_out` instead.

Her organization is also approved for a customer-managed encryption key (CMEK). When several restrictions on changing a Claude Tag Bundle describe one organization, the Claude Tag API (beta, Claude Enterprise only) responds according to the first match in this order:

1. Restricted compliance configuration, such as zero data retention
2. Uses CMEK
3. Approved for CMEK, or a setup in which Anthropic cannot rule out such a key
4. Stores its data outside the US
5. Not enabled to run Claude's sessions in the cloud

Item 3 precedes item 4, so the `400` wins. One error thus reveals only one restriction. For the full picture of what the organization can change, she asks her Anthropic account team.